**Questions and answers: why Zoom integrated Claude, and what it planned next**

*Why did Zoom pick Claude for Zoom AI Companion, its AI assistant?*
Anthropic's case study says Zoom integrated Claude for its accuracy, quality and safety features, which match Zoom's commitment to responsible AI. It adds that Anthropic's focus on safety and human-driven development resonated with how Zoom approaches responsible AI.

*How quickly did Zoom adopt new models?*
Claude 3.5 Sonnet was deployed by Zoom within two weeks of its release. The case study also reported that Zoom's AI features were being enhanced within two weeks of new model releases.

*What did Zoom say it gained?*
Will Siegelin, Product Manager at Zoom, said: "Partnering with Anthropic, along with other LLMs as part of our federated approach, has allowed us to keep rapidly innovating and respond to customer requests for new features quickly, which really differentiates us in the market." The federated approach is Zoom's practice of using Claude together with other third-party models. Siegelin also said: "Deploying Claude models as part of our federated approach allows us to offer more enterprise-grade AI capabilities while meeting our largest customers' high standards for intelligence, reliability and security."

*What was Zoom planning?*
Zoom planned to expand AI Companion around cross-cultural communication. According to Chief Technology Officer Xuedong Huang, Zoom was exploring the use of Claude to break down language barriers in global meetings and to generate culturally nuanced communications automatically, with the goal of an AI-first productivity hub adapted to each user's needs.